A developer watching a streamed Claude response may see events stop for a moment right after a search query appears. That gap is expected when the Messages API request has streaming enabled and carries the web search tool: the stream waits while the search executes. Search events, including the results that follow the gap, come through the stream itself.